# Bug report: a per-minute usage chart draws a zigzag with holes

**Product:** Usage and Cost Analytics API (beta), `GET /v1/organizations/analytics/usage`

**Reported behavior.** A chart plots rows in the order they arrive. The line jumps back and forth in time, some minutes are absent, and the last few minutes look idle.

**Query parameters used, besides the date range:**

```text
time_bucket_width=1m
```

**Cause 1: ordering.** The bucket width only splits the data. Rows are still ranked over the entire range by the `order_by` metric, with the largest at the top, so the busiest minute came first.

**Cause 2: absent minutes.** A bucket with no usage or cost yields no row at all. The chart code expected one row per minute.

**Cause 3: the idle tail.** A recent bucket can also lack rows because its data has not arrived yet, so an empty latest minute does not prove that traffic stopped.

**Fix.** Ask for time order, oldest bucket first:

```text
time_bucket_width=1m&order_by=time&order=asc
```

Without `order=asc`, `order_by=time` starts from the newest bucket. If the query is grouped later, the rows inside each bucket arrive largest first.

The chart should also position each point from the row's own fields. Every row carries `starting_at` and `ending_at` for the period it covers, which here are the bucket's bounds, along with a `group` object listing every dimension (`null` for those not grouped) and a metrics object. That object is `usage` on this endpoint and `cost` on `GET /v1/organizations/analytics/cost`.

**Notes for the axis.** Buckets are in UTC. The other available widths are `1h` for hours and `1d` for days, and both can have the same gaps.